If a Haiku request leaves effort unset and the Claude API applies `medium`, the model behind it is Claude Haiku 5.5, whose adaptive thinking lets the model itself choose how much to think under the guidance of effort. No such default exists on the previous generation. Claude Haiku 4.5 lacks the effort parameter altogether, and its thinking is configured by hand through `thinking.type: "enabled"` with `budget_tokens`, the mode called extended thinking.